# Configuration review: a third-party Claude Desktop profile against v2.37337.1

This review checks a macOS profile for a third-party (3P) deployment against the changes in Claude Desktop v2.37337.1 (2026-10-13). The settings are listed as plain name and value pairs rather than in profile syntax.

```text
isDxtSignatureRequired        true
enduserAttribution            false
disabledBuiltinTools          web_fetch
disableNonessentialServices   true
```

**Line 1: rename it.** The release removed `isDxtSignatureRequired`, `isDxtEnabled` and `isDxtDirectoryEnabled` as a breaking change. The old name is an unrecognized key, so unsigned extensions load. Use `isDesktopExtensionSignatureRequired` with the same value. The other replacements are `isDesktopExtensionEnabled` and `isDesktopExtensionDirectoryEnabled`.

**Line 2: fix the capitalization.** The key is `endUserAttribution`. With the former spelling, the setting is ignored and end-user attribution is on. Only the Windows registry, where names ignore case, still reads the old form. Two sibling keys were removed too. `trustBootstrapLocalExec` gave way to `trustBootstrapDelivery`; with the old name, a `bootstrapUrl` set by device management (machine policy only on Windows) is trusted without asking each user. `inferenceGatewayHeaders` gave way to `inferenceCustomHeaders`; with the old name, no custom inference headers are sent.

**Line 3: use the tool's real name.** Underscored or hyphenated entries trigger a configuration warning added in this release, which names `WebFetch` as the correct form. A `WebFetch` or bare `Bash` entry added by device management also reaches Cowork and Chat conversations already open.

**Line 4: valid, with narrower effect.** It no longer turns off Chart.js, Grid.js, and Mermaid in artifacts, which ship with the app.

**Possible addition.** The release introduced `developerModeEnabled`, which lets admins turn off Developer Mode and block installing extensions from a folder, on both 3P and standard deployments.